**Jupyter Notebooks and scalable prompt evaluation**

A Jupyter Notebook is a great way to start prompt engineering, according to the July 2024 Claude Cookbook guide on Retrieval Augmented Generation (RAG). The guide stresses measuring prompt performance empirically. It also notes that as datasets get larger and prompts become more numerous, tooling that scales with the project becomes important. Promptfoo, an open source LLM evaluation toolkit, is the tool it introduces for that stage.